A car-wash franchise's operations lead asks how many times the staffing assistant has been revised, and on which dates. The developer starts reconstructing an answer from commit messages and old chat threads, then finds gaps where someone ran a change by hand.

Claude Managed Agents can supply that history itself. The assistant is an agent, and each update that changes an agent creates a new version of it. The Java SDK lists those versions under the beta namespace, given the agent ID:

```java
for (var version : client.beta().agents().versions().list(agent.id()).autoPager()) {
    System.out.println("Version " + version.version() + ": " + version.updatedAt());
}
```

Calling `autoPager()` on the list result lets the loop run through every version. On each item, `version.version()` identifies the version and `version.updatedAt()` gives its update time, which covers both halves of the question.